"Do I have to copy a credential somewhere?" asks a developer whose translation-checking agent for a museum's audio guides runs as one long-lived program on one server. That program both picks up sessions and executes them.

In Claude Managed Agents self-hosted sandboxes (beta, header `managed-agents-2026-04-01`), the answer for this layout is no. Each work item claimed from the queue can carry a per-session `secret` from Anthropic, which the worker authenticates with. When claiming and running happen in the same process, the worker hands that secret along on its own. Two setups behave this way: the SDK's `EnvironmentWorker` started with `run()` (`Run()` in Go), and `ant beta:worker poll` used without the `--on-work` flag.

Forwarding becomes the developer's job only once his own code stands between the claim and the worker, for example a script passed to `--on-work` that starts a container for each session.